**Two beta tools for Claude in C#, April and May 2026**

C# developers who wanted a tool for memory received one on 2026-05-05, when version 12.18.0 of the Anthropic C# SDK shipped the beta memory tool. Those who wanted an advisor got theirs nearly four weeks sooner: version 12.14.0, dated 2026-04-09, introduced the beta advisor tool. Both carried the beta label when they were released.